Halfway through typing his next instruction, Kofi, a student on a coding course, realizes that Claude seems to need his approval for a command. He can't answer it, and his unfinished sentence is still sitting in the input box.

This is intended behavior from Claude Code 2.1.339. That release changed permission prompts, and the questions Claude asks, to wait while the user has an unsent message. Kofi can't respond until the draft is dealt with.

He has three ways to do that:

- Send the message.
- Clear it.
- Stash it with Ctrl+S.

After any one of these he can answer the prompt. Since Kofi isn't ready to send his instruction and doesn't want to clear it, he presses Ctrl+S and then gives his answer.